`.with_raw_response` in v1 of the Anthropic Python SDK returns new response classes whose body is read through methods. After an awaited async call, use `await response.parse()`, `await response.text()` and `await response.read()` where `0.x` code had `.parse()`, `.text` and `.content`. After a sync call, `response.text()` replaces `.text` and `response.read()` replaces `.content`.

```python
# async client, response from an awaited .with_raw_response call
parsed = await response.parse()
text = await response.text()
raw = await response.read()

# sync client
text = response.text()
raw = response.read()
```